**`Ctrl+T` inside Claude Code's `/theme` picker**

`Ctrl+T`, pressed while the `/theme` picker menu is open in Claude Code, toggles syntax highlighting for code blocks. The toggle controls whether code in Claude's responses uses syntax coloring. This function of the key works only inside the `/theme` picker. Among Claude Code's general controls, `Ctrl+T` has a different job: it shows or hides Claude's task checklist in the status area.